**Going back as far as 0.16.x: a go/no-go sheet**

Release 0.16.x of self-hosted Claude Managed Agents, and anything older, has conditions of its own as a rollback target. It also inherits the conditions for 0.17.0 and earlier and for 0.18.0 and earlier. In this sheet, a *redeploy* runs the old release on the migrated database, and a *restore* brings back the database backup.

| Check | Rule |
| --- | --- |
| Sandboxes run on Google Kubernetes Engine (GKE) | Go only if the cluster is still on GKE 1.35. Choosing a restore over a redeploy doesn't lift this condition. |
| Sessions served by the new release | After a redeploy of 0.16.x or earlier, they can fail or end, and their `/workspace` files can be lost. |
| Unsure whether the database is accepted | Try the redeploy. A refusing release leaves the database as it was, so a restore remains possible. |
| Raised `limits.max_event_read_bytes` or `limits.max_model_request_bytes` | Leave both out of the old files, because 0.16.x and earlier don't start with either one. For later targets you copy the raised values, since a session that has outgrown the old limits ends permanently at its next turn. |
| Clients use the `self-hosted-2026-12-01` beta | Releases 0.17.0 and earlier can refuse it. Remove it from the clients while they're stopped. |
| An environment has its own host list, or a role's permissions were changed | Releases 0.18.0 and earlier ignore both. Enforce the limits in your firewall or identity provider. |
| PgBouncer 1.26 or later in transaction mode | Releases 0.18.0 and earlier can stall behind it. Leave transaction mode. |